From a hotel room, Fatima tried to sign in to her Claude account to finish a conference talk and got only "There was an error logging you in." The message gave no reason, and retyping her details changed nothing.

For a generic login error like this one, Claude's troubleshooting steps are three:

- Make sure no VPN is in use when accessing Claude.
- Disable any browser extensions that are currently active.
- Clear the browser's cache and cookies.

Fatima's laptop connects to a VPN when she travels, so she turns that off, then switches off her extensions and clears cache and cookies before trying again. If the error is still there after all three steps, the next move is to check Claude's status page, status.claude.com, for active incidents.